Does a valid JSON Schema automatically qualify for enforcement on Claude's tool inputs? Not necessarily. The Claude API takes the schema in a tool's `input_schema` in the standard format, so the syntax is the familiar one, yet some limitations apply and only part of JSON Schema can be used. This subset rule belongs to strict tool use, the feature enabled by setting `strict: true` on a tool definition.